**Design note: how streaming and HTTP handling grew in the Anthropic Java SDK, February to April 2025**

The transport layer of the Anthropic Java SDK (`anthropic-sdk-java`) gained most of its early controls across five releases. They fall into three groups.

**Timeouts.** The first step came in 0.2.0 (2025-02-12), when the Java client started to send client-side timeout headers. That release also dropped unnecessary enums. Finer control followed in 0.6.0 (2025-03-05), which let callers configure timeouts granularly.

**Streams.** Version 0.3.0 (2025-02-21) gave `AsyncStreamResponse`, the type for asynchronous streamed responses, an `onCompleteFuture()` method. It also got rid of the client's checked exceptions and supported `JsonField#asX()` for known values. A month later, 0.9.0 (2025-03-25) added two more streaming pieces: a message accumulator helper and an exception type for SSE, which stands for server-sent events.

**Responses.** Raw response access arrived in 0.6.0, for callers that want the HTTP response itself. Convenience methods for some response headers, though not all of them, came in 0.9.0. Version 1.1.0 (2025-04-03) then listed a performance improvement: `HttpResponseFor` began caching its parsed type.

One caution applies to this sequence. The 0.6.0 release that supplied raw responses and granular timeouts also refactored the multipart form-data implementation, and that refactor was a breaking change. A project that upgrades from 0.5.0 to obtain the timeout settings takes on the multipart change in the same step.